Writing a policy for an application on Claude Platform on AWS starts with a list of the API capabilities that the application uses, since permissions are required capability by capability. For each one, the policy author needs the exact action names and resource ARNs. These permissions are IAM actions, and Anthropic lists them, with policy examples, at `https://platform.claude.com/docs/en/api/claude-platform-on-aws-iam-actions.md`.